# Decision guide: reading `Couldn't reach the background service (...)`

Claude Code hosts background sessions in a background service. When you start a session with `/background` or `claude --bg` and the service isn't available, the text in parentheses gives the reason. Choose your next step from that reason.

**The reason describes a launcher problem.** The environment variable `CLAUDE_CODE_PROCESS_WRAPPER` names a launcher, and the session can't start or reach the service because of it. Claude Code refuses to start a process when that value is unusable, since the alternative would be running without the launcher. Configuration messages open with the variable name, for example ``CLAUDE_CODE_PROCESS_WRAPPER: launcher `/opt/corp/launcher` is not an executable regular file``. Fix the launcher or the value.

**The reason is `EACCES`.** Claude Code couldn't run its own binary. On an npm installation, the usual cause is `npm install -g @anthropic-ai/claude-code` replacing the binary at that moment, started either by you or by the auto-updater. Opening a session from agent view shows the same reason after `Couldn't start the background service`.

**The reason is `ENOENT` or `ENOEXEC`, or `EPERM` on Windows.** These codes can appear in place of `EACCES` during the same npm reinstall window. Check whether an install was running.

**The reason is `EUNKNOWN` on Windows.** The message looks like this, with `daemon` in place of `background service` on some accounts:

```text
Couldn't reach the background service (spawn background service: EUNKNOWN: unknown error, uv_spawn) — run 'claude daemon status'
```

Windows refused to start a program and returned an error code with no standard name. An npm reinstall can produce it briefly. When it persists across retries, the cause is different, usually a software restriction policy such as Group Policy or AppLocker blocking the program.